`always_allow` is the default permission policy for custom tools in Claude Managed Agents (beta), whereas the MCP toolset defaults to `always_ask`. A Model Context Protocol (MCP) tool that you wrap as a custom tool takes the custom tool default, so it does not inherit `always_ask`. Add a `permission_policy` to each wrapped tool's declaration. Java and PHP spell the field `permissionPolicy`, while C# and Go spell it `PermissionPolicy`.